**Q: What sequence does tres-report-create follow? I want to know where a silent failure would get caught.**

The `tres-report-create` skill of the TRES Finance plugin for Claude Code defines this workflow:

- Step 0: clarify the report type, date range and currency.
- Step 1: trigger the export with GraphQL through the `execute` tool of the `tres-mcp` MCP server.
- Step 1b: if the report isn't in the skill's tables, derive it from the schema.
- Step 1c: verify that a report row was actually created, polling by exact name.
- Step 2: poll the report query until status == DONE.
- Step 3 (optional): download and analyze the file.

Step 1c is the check that catches silent failures.